Engineers who build applications with Claude have their own role-based credential among the four in the Claude Certification Program. The training it includes covers agent development, tool use and the Claude API. Anthropic marked it as new in the program expansion announced on July 23, 2026, and its name is Claude Certified Developer: Foundations.